Finding a company's brand materials means querying several tools, each of which stores content differently: Notion, Atlassian Confluence, Box, Google Drive, Microsoft 365's SharePoint and OneDrive, Slack and others. Tribe AI's Brand Voice plugin for Claude Cowork handles this with a set of platform-specific query patterns and tips meant to maximize brand material discovery. They are collected in a reference file of the plugin's discover-brand skill, named `search-strategies.md`.